**Q: My Mac app starts Zoom meetings for hosts. Am I right that I shouldn't switch on the host buttons until the user's privileges have been checked?**

That's right, according to the macOS Join/Start Pattern in the Zoom plugin's Meeting SDK skill, part of Anthropic's knowledge-work-plugins repository. The last step of its start (host) flow reads: "Host-only controls enabled after privilege verification."

That step comes third. First the backend provides the host's `ZAK` token and a role-aware signature, and second the start flow executes with the host token. Running the start flow is therefore a separate step from enabling the controls. The app turns on host-only controls only once privilege verification has taken place.